**Questions and answers: the tools of the J.P. Morgan Asset Management (55ip) connector**

*Which tools does the connector give Claude?*
The J.P. Morgan Asset Management (55ip) connector provides four:

- `generate_proposal`
- `generate_proposal_pdf`
- `get_proposal_results`
- `get_proposal_status`

*What is the "proposal" that all four names mention?*
The document at the center of the connector is the Tax Transition Proposal, a personalized proposal about moving a client's portfolio to a different investment strategy. The Claude marketplace listing credits 55ip's ActiveTax Technology® with enabling advisors to generate these proposals. It says the same technology lets them compare realized capital-gain scenarios, drawing on what the client prefers in terms of investments and tax budget.

*Can an advisor produce something to show a client?*
Yes. One use that the listing describes is preparing for a client conversation. The advisor generates a personalized Tax Transition Proposal to help illustrate the scenarios, and the existing workflow allows a PDF to be created from the results.

*Can the connector carry out the transition?*
No. The 55ip MCP (Model Context Protocol) integration does not create transactions, and proposals are its only output. The tool list is consistent with that limit, since every one of the four names concerns a proposal.

*What role does the proposal play, then?*
It lets the advisor explore a transition before taking action. The advisor evaluates the alternatives in the proposal first and decides how to proceed afterward.